A new hire on a legal-template marketplace is writing the spec for Claude account login and has two Anthropic references open: a general one on OAuth endpoints and parameters, and one on sign-in scopes, tokens, and claims. She needs a rule for which to trust.

Use both, with a fixed priority. The general reference holds what signing in with Claude shares with Linked billing: endpoints, client authentication, token requests, lifetimes, redirect URI rules, and definitions of terms. It also holds the billing scopes, which Linked billing uses. Wherever the two differ, a sign-in request follows the sign-in rules.

Refreshing is one such case. The general refresh rules cover billing connections only. For sign-in, each refresh replaces the `refresh_token`, and the old one stops working with no grace period. Signing in with Claude is a Beta Service, so the spec can need updates.